A `409` keeps coming back when a dental supply retailer adds a key for its shipping provider. The developer narrowed the paths twice with no effect. Months earlier, a colleague had set up the same host in claude.ai with a limit on HTTP methods.

The Claude Tag API (beta, Claude Enterprise organizations only) returns `409` when adding or updating a credential would create either of two overlaps inside one Bundle. The first is an identical set of hosts and path prefixes, order ignored, shared with a credential that isn't read-only. The second is covering any host that a read-only credential covers, regardless of paths.

The colleague's credential is read-only, meaning the API can read it but not change it, because a method limit is a setting the API lacks. Editing `path_prefixes` can't clear that conflict. Change or delete the read-only credential in claude.ai.